# Before and after the Compliance API toggle

Several kinds of organization enable the Compliance API with a **Compliance API** toggle on the Compliance page of the Claude Console. This checklist compares two of them: a standalone Claude Console organization on the Claude API and a Claude Models on Google Cloud (Anthropic managed) organization.

## Before

- Know the effect. Enabling the API starts activity recording. Transcript capture for local sessions (those on users' machines) starts too, but for Claude Enterprise organizations.
- Standalone organization: an organization admin goes to `platform.claude.com/data-controls/compliance`.
- Google Cloud organization: a person with the `roles/claude.admin` IAM role enters the Claude Console by way of the Google Cloud console.

## If the toggle is not there

For a Console organization on the Claude API, the page may return page-not-found or omit the **Compliance API** section. Confirm that you are an admin and that no parent organization sits above yours. When both hold and the toggle is still absent, the organization might be ineligible for self-service enablement. Raise it with your account team or Anthropic support.

## After

- Standalone organization: the change applies immediately. Create a new Admin API key, which gives access to the Activity Feed. Do not look for a Compliance Access Key.
- Google Cloud organization: skip key creation entirely, since neither a Compliance Access Key nor an Admin API key is part of this setup. Authenticate with Google Cloud credentials. To form the Activity Feed address, take the base URL without the workspace and add `/v1/compliance/activities` to the end.